**Every revision gets a full re-check**

After a writer agent revises its work, the next review covers the entire document from the beginning, criteria that passed earlier included. That happens because a new checking agent is used on each iteration, with nothing retained from the previous round. This statelessness is a property of the Outcomes grader in Claude Managed Agents, a beta feature in which you supply a rubric and the writer keeps revising until the grader is satisfied or the iteration cap you set is reached.